For navigating in Brave Browser, Claude can be given `open_url`, `go_back` and `go_forward`. For handling tabs, the matching set is `get_current_tab`, `list_tabs`, `close_tab`, `switch_to_tab` and `reload_tab`. Both groups of tools come from the same extension in the Claude marketplace, Brave (AppleScript), which controls the browser through Brave's AppleScript API.